Two tool names appear under the "Tools" heading of a Claude marketplace listing devoted to managing AWS resources from an AI assistant:

- `suggest_aws_commands`
- `call_aws`

Both identifiers are written in lowercase with underscores between the words. They belong to the AWS API MCP Server, the server that can be added to Claude from claude.com and that relies on AWS CLI commands to let assistants manage those resources.